A support-ticket triage service in Go stops listening the moment its Claude Managed Agents session goes idle. Simple tickets work. Tickets where the agent needs approval for a tool come back unfinished, because the service has already left its event loop.

Idle does not always mean the turn is over. An idle event carries a stop reason, and `requires_action` means the session is waiting on the application, so the loop has to keep streaming. With the Go SDK's beta API, the loop should end on `anthropic.BetaManagedAgentsSessionStatusIdleEvent` only for other stop reasons:

```go
events:
for stream.Next() {
    switch event := stream.Current().AsAny().(type) {
    case anthropic.BetaManagedAgentsSessionStatusIdleEvent:
        if event.StopReason.Type != "requires_action" {
            break events
        }
    }
}
```

`stream` comes from `client.Beta.Sessions.Events.StreamEvents`. The service answers each paused tool call at that call's own event by sending a confirmation, and it stays in the loop to receive what follows.